Field reps using a sales CRM must check their own calendars and type an exact free hour before the built-in assistant will book anything. They would prefer to say "find me an hour on Monday."

The assistant needs a way to read as well as write. When a Claude API agent's `tools` array holds both `list_calendar_events` (events on a given date) and `create_calendar_event` (a new event), it can check the existing schedule before booking. Anthropic's Python tutorial sends this request to `claude-opus-5-6`:

```python
messages = [{
    "role": "user",
    "content": "Check what I have on Monday, March 30, 2026, then schedule a one-hour planning session that day that avoids any conflicts.",
}]
```

The listing tool returns a meeting from `14:00` to `15:00`. In the tutorial's expected output, the model reports that 2pm to 3pm meeting and schedules the planning session for 10am to 11am to avoid the conflict.